**Q: When does a Claude-made Android widget get to touch my connected apps, and can a single widget use two of them?**

It waits for your permission. A custom widget in Claude for Android that uses a connected app (also called a connector), Claude itself, or an outside website doesn't use them until you tap "Allow" in the Claude app. From then on, it can use them even while the app is closed.

Each widget can use one connected app. To combine content from more than one, a scheduled task can do that. Note that a widget that gets an app's content through a scheduled task doesn't ask first. Custom widgets are in beta on the Pro, Max, and Ultra plans.